A junior analyst has only one copy of his firm's slide template, plus a spreadsheet in euros and a PDF report in dollars, and he worries about damaging the file or mixing currencies. Phase 1, data extraction, of the pitch-deck skill in Anthropic's anthropics/financial-services repository addresses both worries.

The skill tells Claude to begin by copying the original template to `[filename]_backup.pptx` before any modification, because direct XML editing or unexpected errors can corrupt files. Claude then identifies all source materials (Excel, CSV, PDF reports, Word documents, databases and web sources), extracts the relevant data points from each, and validates all numbers against the original sources. Next it standardizes units and currency, converting all figures to the primary unit and currency used in the template. Finally, it notes any calculations that need verification, using the formulas in the skill's `calculation-standards.md` file.